**`betafallback.WithBetaFallbackState` (Go) and `fallbackState` on `RequestOptions` (Java)**

`betafallback.WithBetaFallbackState(state)` is how the Go Claude SDK passes state to the beta refusal fallback middleware, which retries refused requests on another model. Java does the same job with `RequestOptions.builder().fallbackState(state)`. The two SDKs also create the state differently.

Go:

```go
state := &betafallback.BetaFallbackState{}
```

Java:

```java
BetaFallbackState state = BetaFallbackState.create();
```